**Is 1,200 a minute the ceiling for everything?** A former teammate left a note saying Claude Managed Agents allows 1,200 requests per minute. Our signup flow makes a new session for every visitor, and we expect peaks of around 500 a minute. We should be fine, right?

No, that note gives the figure for read endpoints such as retrieve, list and stream. Making a session goes through a create endpoint, and create endpoints fall under the lower limit of 300 requests per minute for each organization. Creating agents and creating environments belong in that category too. A peak of 500 session creations per minute is 200 over the limit, so the flow needs pacing. Managed Agents is in beta, and organization-level spend limits and usage-tier rate limits also apply.